**Backing up or migrating Claude for Government desktop data**

An administrator preparing a replacement workstation for a Claude for Government user can't count on sync or on the Windows roaming profile to bring Claude Desktop conversations and projects along, because neither carries them. The method is to copy the folders containing the user's data with endpoint management tools, which also serves as a backup. Be aware that whatever Claude Desktop data the destination device already has is replaced by the copy. Pointing the app at a different folder isn't possible, since the per-user application data directory is fixed in place.